Voltn, the European file sharing and collaboration platform, keeps an audit trail, and its connector for Claude writes to it. According to the connector's marketplace listing, every action taken through the connector is recorded there. The record includes the identity of the connector and the IP address from which the action originated.